**Worked example: reading a teacher's request**

Suppose a teacher using Anthropic's `k12-lesson-plan-creation` skill writes early in a conversation, "I teach in Oregon, and my class revised our consensus model yesterday." Several messages later the teacher adds, "Plan a grade 7 lesson on `MS-LS2-3`."

The skill's science reference directs Claude to assess four things before asking any question: state, OpenSciEd (OSE) curriculum use, grade band, and standard and phenomenon context.

*State.* The "I teach in [state]" pattern counts as a state signal, as would a bare state name or a state-specific code like TEKS, SOL, OAS or CA-NGSS. Claude is to store Oregon, pass it as the jurisdiction in the Knowledge Graph standard lookup, and update the default standard framework to match.

*Curriculum.* The latest prompt never mentions OpenSciEd, but signals anywhere in the conversation count. "Consensus model" is listed as OSE terminology alongside anchoring phenomenon, driving question and "figuring out"; the explicit name or context making OSE use probable would also qualify. This teacher is OSE-confirmed. With no such signal, the label would be not OSE-confirmed.

*Grade band and standard.* Grade 7 falls in the 6–8 band, and the code is supplied.

*Grounding.* If the Learning Commons Knowledge Graph, a connector to academic standards, is connected, Claude follows the Science part of `references/learning-commons-kg.md`. If it is not, Claude proceeds from best knowledge and adds the disclaimer footer.

*Design.* An OSE-confirmed teacher already has the curriculum, so a copy or light adaptation of an OSE lesson is not allowed. Claude studies the Knowledge Graph's OSE materials for the phenomenon, practices and routines tied to the standard, then designs its own investigation and discussion sequence that reaches the same three-dimensional learning by a different route.